**Q: New to all this. Does every agent that launch-your-agent builds come with memory, or how does it decide?**

It depends on your answer to question 7 of the interview: "Should run #10 be smarter than run #1? What should it remember?" If each run is independent, Anthropic's launch-your-agent skill adds no memory store, which keeps the Claude Managed Agents setup simpler. If the agent should remember your preferences, past decisions or what it already processed, the skill plans one memory store, a place for knowledge that accumulates across runs. That store is set to `read_write` and attached to every session or deployment, and it is seeded with 2–3 starter memories at launch.